Can Anthropic remotely read the log or reach the server when you host Claude Managed Agents yourself? It can do neither, because a self-hosted server gives Anthropic no remote access. The parties that do connect to the server are your applications and your workers, which are the programs that run the agent's shell and file tools. Connections between server and workers start on the worker's side only, with the server never initiating one.